# Design note: boot sequence for a project browser built on the TypeScript Agent SDK

**Situation.** The application launches first, and the user chooses a project folder some time later. It also offers its own tools to the model.

**Tool server.** The tools are served by `createSdkMcpServer()`, which creates an MCP (Model Context Protocol) server inside the application's own process and returns a `McpSdkServerConfigWithInstance`. Only `name` is required. `version`, `instructions`, `tools`, `alwaysLoad` and `timeout` are optional, and `tools` is an array of definitions made with `tool()`.

```typescript
const server = createSdkMcpServer({
  name: "project-tools",
  instructions: "Use these tools to look up project notes.",
  tools: [notesTool], // defined with tool()
  alwaysLoad: true,
});
```

We supply `instructions` because the server returns that text from `initialize` and the model receives it as an MCP instructions block. We set `alwaysLoad: true` so that this server's tools remain in the initial prompt rather than being deferred behind tool search. The server-level flag combines with the `alwaysLoad` flag that `tool()` accepts for a single tool.

**Process startup.** Since the folder is unknown at launch, the application uses `prewarm()`, an alpha function that needs SDK v0.3.282 or later. It starts a spare Claude Code process, which `claim()` later binds to a session. The basic shape is:

```typescript
const spare = await prewarm({ options: { maxTurns: 3 } });

// When the user opens a folder
const claimedQuery = spare.claim({
  prompt: "What files are here?",
  options: { cwd: "/path/to/project" },
});
```

Messages are then read with `for await (const message of claimedQuery)`.

**Constraint.** A claim cannot change `mcpServers`, which keeps its value from `prewarm()`. The tool server therefore has to be configured at boot, and sessions needing a different set of servers need a separate spare.